Twenty-four hours, counted from the last use and not from the first, is how long the Claude API keeps the compiled form of a JSON schema on Claude 5.5 and earlier models, a group that includes Claude Mythos Preview. Repeat requests with that schema are much faster during the window. The mechanism is the automatic grammar caching in structured outputs, where a grammar is what the API compiles each schema into.